**My toy search script with Voyage AI embeddings works on six strings in memory. Where do I learn to turn that into proper RAG with a vector database?**

Go to the RAG recipe in the Claude Platform cookbook:

https://platform.claude.com/cookbook/third-party-pinecone-rag-using-pinecone

RAG stands for retrieval-augmented generation. The cookbook offers detailed recipes for doing it with embeddings, and vector databases are part of what it covers. Your script already shows the retrieval idea at small scale: documents and a query are converted into embeddings, and a nearest neighbor search finds the most relevant document. The recipe is the place to read next when you want the detailed treatment, including the vector database that an in-memory example leaves out.